**Listing an MCP server is only half of the request**

A Go request to the Claude API that fills in `MCPServers` and stops there is incomplete, and so is one that has only a toolset. The server's `Name` has to appear again as `MCPServerName` on a `BetaMCPToolsetParam` inside `Tools`. This pairing is a requirement of the beta MCP Connector on `client.Beta.Messages.New` in the Anthropic Go SDK. Reusing one variable keeps the names identical.

```go
name := "my-server"
servers := []anthropic.BetaRequestMCPServerURLDefinitionParam{
    {URL: "https://mcp.example.com/mcp", Name: name},
}
tools := []anthropic.BetaToolUnionParam{
    {OfMCPToolset: &anthropic.BetaMCPToolsetParam{MCPServerName: name}},
}
```